The stakeholder-update skill in Anthropic's Product Management plugin lists four situations in which it should be used. The first is writing a weekly or monthly status for leadership. The second is announcing a launch, and the third is escalating a risk or blocker. The fourth is translating the same progress into different versions: an exec-brief one, an engineering-detail one or a customer-facing one.